Before a release, the maker of a podcast show-notes tool replays a few short sessions on `claude-haiku-5-5`, sees no failures, and writes "history handling verified" in the changelog. That claim may be too strong.

On the Claude API, preserved thinking includes a prefix check, which fails a thinking block whose preceding content changed. A clean run has no error and no `prefix_binding_mismatch` entry in the response's `input_transformations` array. It shows only that the blocks checked, in the sessions that ran, are valid.

The run proves nothing if any of these holds:

- The session had no thinking blocks. With adaptive thinking, `claude-haiku-5-5` can skip thinking on an easy prompt.
- The code removes all thinking, or the model doesn't have preserved thinking.
- The `thinking-binding-controls-2026-08-01` beta header wasn't sent, and the model might let failing blocks through without an error.